# Self-test: four scenarios on fine-grained tool streaming

Fine-grained tool streaming is the Claude API mode, enabled per tool with `eager_input_streaming: true` on a streaming request, that delivers tool input without server-side buffering. Try each scenario before reading its answer.

**1. A coding assistant's tool receives whole source files, and users dislike waiting at a blank pane. Which streaming mode fits?**

Fine-grained. It suits latency-sensitive applications with large parameters like code blocks or documents, because the first fragment comes earlier than under standard buffered streaming. In exchange, the API skips JSON validation and the client must deal with partial or invalid JSON.

**2. A colleague predicts many tiny, choppy fragments. Is that right?**

Typically not. Fragments start flowing once the parameter begins, each delivered the moment it is written, and relative to buffered streaming they tend to be longer and to break mid-word less often. Strict tools are the exception: their input may still come in larger parts or all at once at the end of the call.

**3. The accumulated input stops in the middle of a string. What is worth checking?**

The stop reason, which records why the response ended. A value of `max_tokens` means the response may have cut the parameter off partway.

**4. A request contains a computer use toolset entry and the `fine-grained-tool-streaming-2025-05-14` beta header. What happens?**

The API rejects it, as it would with a browser use toolset entry. Removing the header and setting `eager_input_streaming` on the user-defined tools that need it yields an accepted combination.